Normally the identity administrator at a craft brewery onboards a new caller by creating an app entry with a shared secret and every grant type switched on. The next caller is a self-hosted Claude Managed Agents deployment, which signs workload authorization grants (JWTs) and trades them for access tokens, and that routine doesn't apply.

A client is needed only if her OAuth authorization server requires one. Hers does, so she registers it with `private_key_jwt` under the deployment's key set. The client ID can't be the deployment's issuer URL. She allows only the JWT bearer grant type and accepts each `jti` once.

The client assertion, the signed JWT that authenticates the client, has her server's issuer URL as its `aud`, and its `exp` is 150 seconds after its `iat`. She gives the client ID to the deployment's operator. If the key set is pasted, she replaces it in this client with each new set.